**Q: My company builds on the Claude Console. Can we manage and delete plugins through the Plugins API like any other Anthropic customer?**

No. The Plugins API, including the Delete Plugin endpoint `DELETE /v1/organizations/plugins/{plugin_id}`, is available to Claude Enterprise organizations only. Claude Platform organizations, the ones that use the Claude Console, cannot use it.

There is a second exclusion: organizations with HIPAA readiness enabled do not have the Plugins API either. Being on Claude Enterprise is therefore not enough if HIPAA readiness is turned on. An organization that is on Claude Enterprise without that setting can call the Delete Plugin endpoint with an Admin API key holding the `write:plugins` scope.